After an employee's online post caused a stir, the people lead at a regional restaurant chain tells counsel, "We need something on social media." The request is vague, and a draft written straight from it could miss the point. The `policy-drafting` skill in the employment-legal plugin of Anthropic's claude-for-legal repository makes scoping its first step, before any jurisdictional scan or drafting. Claude establishes three things. The first is what the policy is for, such as remote work, parental leave or social media. The second is why it is needed now: a legal requirement, an incident, growth, or a gap someone noticed. The third is whom it applies to: all employees, certain roles, or certain locations. For the restaurant chain, the topic is social media, the trigger is an incident, and the remaining question is which staff it covers.